# Worked example: reading an Inference hooks outage from the Activity Feed

A Claude Enterprise organization runs Inference hooks, which hold requests for an allow or deny verdict from its AI security server. **Enforce verdicts** is on, **Mode** is **Allow the request**, and the Compliance API is enabled.

**The server slows down.** Requests that get no verdict proceed uninspected, and each appears in the Activity Feed with reason `endpoint_timeout`. Other trouble calling the server would show as `endpoint_error`, and a fault on Anthropic's side as `internal_error`. Under **Block the request** or **Shadow mode**, these failures would have no individual records.

**The circuit breaker trips.** The failures are sustained and attributable to the server, so enforcement stops and the **Failure handling** choice applies to every inspected request. Here requests go uninspected; with **Block the request**, users would be blocked until a reset. Administrators see a notice in the claude.ai notification center. The feed gains a single `inference_hooks_circuit_breaker_tripped` activity, however many requests are affected, and the team's SIEM alerts on it. Without the Compliance API, that activity would not be recorded.

**The feed goes quiet.** No per-request Inference hooks activities are written during a trip, so the silence doesn't mean that traffic is being inspected.

**The server is repaired, with settings untouched.** From 3 minutes after the trip, Anthropic has been sending a background test request, at most about once per minute, with no user request involved. The repaired server answers one with a deny. That is a valid verdict, just as an allow would be, so the breaker resets and enforcement resumes. The feed holds no entry for this automatic recovery.